A nurse educator at a community hospital posts a patient's name and diagnosis in a public Slack channel by mistake. Claude has never been added to that channel, so a coworker says there is nothing to do beyond removing the post.

The incident still counts. Claude Tag, the Claude app that works in Slack, is not covered by Anthropic's Business Associate Agreement, and by default its keyword search reaches every public channel. The same response applies when protected health information (PHI) is posted in a channel where Claude is turned on, in any public channel of the connected workspace, or in a private channel Claude has been invited to. The first steps are:

1. Report it to the organization's HIPAA privacy officer and follow the incident process.
2. Delete the message in Slack.

Deleting the message doesn't remove it from a transcript Anthropic stores that already includes it.